A sports podcaster is preparing an episode on big bets placed before last month's games. She needs only the large ones, only in one category and date range, and she wants to tell listeners whether those bets paid off.

The Polywhaler plugin for Claude covers this with its whale trade data for Polymarket and Kalshi. It returns the largest recent trades, and they can be filtered in six ways: by market, category, side, size, wallet or date. She can ask Claude for trades in her category, above a chosen size, within the dates she cares about.

Two extras come with conditions. The trade score, a 0 to 100 reading of a single buy, is given for each Polymarket buy. How a trade did is shown once its market resolves, so bets in markets that are still open will not have a result yet.